Claude Platform's release notes carry the updates to Claude API beta features, the experimental capabilities enabled with the `anthropic-beta` header or the SDK's `betas` parameter. They matter to anyone who depends on a beta, because such features may have breaking changes with notice, may be deprecated or removed, may have different rate limits or pricing, and may not be available in all regions. Help with production issues is a separate matter, handled by support at https://support.claude.com/.